**Failing or hanging requests after the move to 5.6 on cloud providers**

Requests that fail or hang on Amazon Bedrock or Google Cloud's Agent Platform can come from having no quota once Claude Code 2.1.354 switched Opus and Sonnet to 5.6, which it did on Agent Platform and across most Bedrock regions. Two variables address it: `ANTHROPIC_DEFAULT_OPUS_MODEL` and `ANTHROPIC_DEFAULT_SONNET_MODEL`. Microsoft Foundry has a related requirement, because its default in that release became Sonnet 5.6. There the choice is between deploying `claude-sonnet-5-6` and pointing `ANTHROPIC_DEFAULT_SONNET_MODEL` at a model that is deployed.